Building a client harness to handle connections used to be required of any developer connecting Claude to Model Context Protocol (MCP) servers. That changed for remote servers on May 22, 2025, when Anthropic announced that the Anthropic API would take care of three jobs automatically: managing connections, discovering tools and handling errors. The feature responsible is called the MCP connector.